**My Claude Pro subscription renews on Friday. Can I cancel Friday morning and skip the charge?**

Friday morning is too late to count on that. A Claude Pro or Max subscription has to be cancelled at least 24 hours before the next billing date to avoid charges for the next billing period, so do it at least a full day ahead of Friday's renewal.

Acting early doesn't shorten what you've paid for. The cancellation only takes effect when the current billing period ends, and the paid plan stays usable until then. To cancel, log in, click your initials or name in the bottom left corner, open Settings > Billing, and click "Cancel" in the Cancellation section.